Status 402 in a log of Claude API traffic marks a request that failed over billing or payment. A 402 is classed as non-retryable, so it does not belong in the backoff loop used for overload errors. Code that classifies errors by type name recognizes the case by the string `"billing_error"`. That type is distinct from `"permission_error"`, which the Claude API returns with status 403.